**Can I sort chat project usage by `message_count` to get a top-ten list of busy projects?**

Not on this endpoint. The Claude API's Get Chat Project Usage endpoint (`GET /v1/organizations/analytics/apps/chat/projects`, Claude Enterprise plan, `read:analytics` scope) supports only `project_id` for `order_by`. That is also the default, and any other value returns 400. A ranking by messages has to be done in your own code after fetching the rows.

Direction is set with `order`, which takes `asc` or `desc` and defaults to `asc` for the `project_id` sort column. One restriction applies: sending `order_by`, or `order` without `order_by`, returns 400 if the request also has `group_by[]` or a filter on `rbac_group_id` or `user_id`.